Whenever someone joins the backend team of a car-rental service, the lead emails them a folder of damage-report instructions and tells them to upload a personal copy for Claude. All of these developers belong to one Claude API workspace.

The ritual is unnecessary. The folder is a custom Agent Skill, a package of instructions and resources uploaded through the Skills API (the `/v1/skills` endpoints). On the Claude API, the sharing scope of custom Skills is the whole workspace, so every member can access what has been uploaded. One upload serves the team: each developer lists the Skill's `type` and `skill_id` in `container.skills` and includes the code execution tool. The same rule means an upload is not private to its author, so a half-finished experiment is accessible to colleagues too. The Skill stays on the API and does not appear on claude.ai or in Claude Code.